**Q: Some people using my setup command want defaults and others want to tune everything. How do I avoid dragging everyone through twenty questions?**

Use progressive disclosure, meaning you start simple and get detailed only as needed. The interactive-commands reference in the plugin-dev plugin's command-development skill shows a Claude Code slash command that opens with one call to AskUserQuestion, the tool for asking the user to choose:

```markdown
Question: "How would you like to set up?"
Header: "Setup type"
Options:
  - Quick (Use recommended defaults)
  - Custom (Configure all options)
  - Guided (Step-by-step with explanations)
```

The answer decides what follows. Quick applies the defaults with minimal questions. Custom asks all available configuration questions. Guided asks questions with extra explanation and provides recommendations along the way.